The founder of a five-person startup has a blunt question while setting up incident coverage: the first person didn't answer, the backup didn't answer either, so what happens next? Anthropic's On-Call Kit doesn't pick for her. Its `ONCALL.md` policy template has a slot called the terminal step, which applies when a page-severity finding was escalated and the escalation also went unacknowledged.

She chooses among three options. The team can repeat-page through the pager's escalation policy, post to a wider channel, or accept an "unattended until morning" posture. The template says the team chooses this deliberately, so even leaving the problem overnight is a written decision. The step is needed because the policy allows just one escalation and never a loop. Since `ONCALL.md` is policy, later changes to her choice go by pull request.